`ANTHROPIC_IDENTITY_TOKEN_FILE` and `ANTHROPIC_IDENTITY_TOKEN` are the two environment variables that can supply the identity token to `setup init`, the command that provisions an MCP tunnel on Claude Platform (research preview). Set exactly one of them, never both. The token feeds into Workload Identity Federation (WIF), the mechanism that `setup init` uses to authenticate.